Your reviewers' answers can go unread when a workspace is pointed at a different bucket, or at no customer-owned bucket, too soon. In the Enterprise Frontier Safeguards (EFS) beta, the safe order has two conditions that come before any such storage change: the team has responded to whatever is open for that workspace, and those items have closed. The items in question are the workspace's Safety Cases, whose response files Anthropic might not read if the bucket changes first.